**`Agent` and `EnvironmentID` on `client.Beta.Sessions.New`**

`client.Beta.Sessions.New` creates a Claude Managed Agents session in the Anthropic Go SDK (beta), and two fields of `anthropic.BetaSessionNewParams` tie it to existing objects. `Agent` is a `BetaSessionNewParamsAgentUnion` whose `OfString` variant holds the agent's ID. `EnvironmentID` holds the environment's ID directly. The agent must already exist. For a specific agent version, use the typed `OfBetaManagedAgentsAgent` variant, which Go SDK 2.16.0 and earlier name `OfBetaManagedAgentsAgents`.

```go
session, err := client.Beta.Sessions.New(ctx, anthropic.BetaSessionNewParams{
    Agent: anthropic.BetaSessionNewParamsAgentUnion{
        OfString: anthropic.String(agent.ID),
    },
    EnvironmentID: environment.ID,
})
if err != nil {
    panic(err)
}
```